**Typo in my workspace name. Can I fix it in the Claude Console? I'd like to rename the default one too.**

You can fix the typo, but the default workspace keeps its name. To change the name or color of a workspace you created, use the Workspaces page in the Claude Console (`platform.claude.com/settings/workspaces`):

1. Select the workspace from the list.
2. Open the **More actions** menu, shown as three dots, and select **Edit details**.
3. Update the name or color and save your changes.

The default workspace, which every Claude Platform organization has, cannot be renamed, archived, or deleted.